**Questions and answers: the beta system message type in the Anthropic Python SDK v2 and TypeScript SDK v1**

Both SDK versions use Claude API version `2026-10-21`, and both define `BetaMessageParam` as a union with one type per role. `BetaSystemMessageParam`, the type for system messages, accounts for most of the new type errors.

*Which messages can have `clear_at` and `output_config`?*
Only beta system messages. In Python they are keys of `BetaSystemMessageParam`, so type checking disallows them on user and assistant dicts. In TypeScript, a function that accepts any role must test `role` before reading either property.

*Why does reading `content` now get flagged?*
The beta system type makes `content` optional. Pyright therefore reports `message["content"]` on a Python `BetaMessageParam`. Use one of these forms:

```python
content = message.get("content")

if message["role"] != "system":
    content = message["content"]
```

In TypeScript the same optionality means `content` on a `BetaMessageParam` can be `undefined`.

*What can a TypeScript system message contain?*
A string or text blocks. The `beta` type additionally permits `tool_addition` and `tool_removal` blocks. Placing an image block there is a compile error.

*How should TypeScript code replace or add blocks on a message of unknown role?*
Check the role first. This applies to the non-beta `MessageParam` union as well:

```typescript
const copy: Anthropic.MessageParam =
  message.role === "system" ? message : { ...message, content: blocks };
```

*Do ordinary messages need rewriting?*
No. The TypeScript change is limited to types, and `{ role: "user", content: "Hello, Claude" }` passes type checking as before. A Python dict literal such as `{"role": "user", "content": "Hello"}` also stays as written.